An AWS administrator at a retailer runs Claude through Amazon Bedrock. Her team plans to adopt misuse detection that keeps data in their own hands, but the storage setup is still sitting in the backlog. She asks where prompts go in the meantime.

On Amazon Bedrock, Anthropic's Enterprise Frontier Safeguards (EFS) is live only once the customer connects their own Amazon S3 bucket. Until then, Bedrock stores copies of prompts and responses in storage that AWS manages. This matters because the EFS guarantees of zero data retention, no operator human review and no training on customer data apply once EFS is live with the customer's own bucket. Connecting the S3 bucket is the step that makes EFS live for her team.